`type` plus `tool_use_id` is the pair of fields that matches two copies of one `user.tool_confirmation` in a Claude Managed Agents (beta) multiagent session. For a `user.custom_tool_result`, the pair is `type` plus `custom_tool_use_id`. The copies exist because your response can show on the primary thread (the session-level stream) and also on the subagent's session thread. Their `id` values can differ, so comparing `id` does not match them.